**Finding plugins nobody uses**

*I want to prune our Claude Enterprise catalog. Which Plugins API field shows how often members use a plugin or skill?*

Use the Analytics APIs for that. They provide plugin and skill usage reporting for Claude Enterprise: which plugins and skills members use, and how often. The Plugins API has a different job, which is inventory and management. It lists plugins, publishes plugins and versions, chooses the served version, controls who can use each plugin, downloads files for review, and checks a Git marketplace before you connect it. For pruning, get the inventory from `GET /v1/organizations/plugins`, get usage from the Analytics APIs, and remove what you no longer want with `DELETE /v1/organizations/plugins/{plugin_id}`.